**Q: Our Inference hooks URL has a path on it, but the Compliance API shows just the domain, and a few records have nothing at all. Is my export truncating it?**

Your export is fine. On the `inference_hooks_config_updated` activity in the Compliance API feed (`GET /v1/compliance/activities`), `webhook_url` holds only the scheme and host of the endpoint that Inference hooks sends prompts, responses and files or their details to after the change. A typical value is `https://hooks.example.com`. The port, path and query are never included.

An empty `webhook_url` has two possible causes. Either the address cannot be shown safely, or the activity was recorded before the field was limited to scheme and host.